A property-management firm runs a maintenance-ticket agent on a Kubernetes cluster. Before updating the agent server, a developer intends to dump the database with whatever client happens to be installed on a laptop, and can't remember where the database password lives.

Upgrading self-hosted Claude Managed Agents on Kubernetes requires `pg_dump`, the database dump tool, on the machine that runs the upgrade, and its version matters. It must have the same major version as the database server, which is 16 or later. With a mismatch, a restore can fail, and a restore may be the only way to roll back after the 0.20.0 migration. If the firm's database server is version 16, the developer needs a version 16 `pg_dump`.

The developer should also check ahead of time that `pg_dump` can connect to the database. In the default install, the password is kept in the `cma-server-db` Secret.